In a multiplayer trivia game, players who get stuck can ask for a hint while a countdown runs. A hint that shows up after the clock expires is useless, so the developer needs the quickest Claude model available, and the hints still have to be clever.

Claude Haiku 5.5 fits this speed-critical case. It offers the fastest response times while maintaining high intelligence. Its model ID on the Claude API is `claude-haiku-5-5`. This Python SDK request also sets effort, the model's main control for speed and cost, to `low`, the cheapest and fastest level:

```python
client = anthropic.Anthropic()

message = client.messages.create(
    model="claude-haiku-5-5",
    max_tokens=1024,
    output_config={"effort": "low"},
    messages=[
        {
            "role": "user",
            "content": "Give a one-sentence hint for the answer 'Saturn' without naming it.",
        }
    ],
)
```